The tres-report-advisor skill in the TRES Finance plugin for Claude Code sets five rules for Claude's answers. Claude works out the user's goal, asking one clarifying question only if the intent is genuinely ambiguous. It recommends one primary report and names the Excel tabs and columns to focus on. Alternatives appear only when they add real value. The answer includes the API type, such as `EXTENDED_RAW_TRANSACTIONS`, along with any filters or date parameters that matter. A good answer runs 3-6 sentences. For the complete catalog of the 18 TRES reports, the skill points to `references/report-catalog.md`.